Mei builds an internal tool in Python that calls Claude Code with nobody at the keyboard. She notices a pause at launch, and she wonders what happens before her prompt is handled, since her code passes in only a short instruction.

The pause includes a search that Claude Code performs by default. `claude -p`, the non-interactive form of the CLI, looks for local `CLAUDE.md` files, settings and MCPs (servers that connect Claude to outside tools such as Slack or Sentry). The Claude Code TypeScript and Python SDKs do the same search by default, so Mei's tool is covered as well. For non-interactive use she will usually want to specify these inputs explicitly, through flags such as `--system-prompt`, `--mcp-config` and `--settings`. Adding the `--bare` flag brings roughly 10× faster startup than the default.